**Showing a model switch in a streaming chat UI**

*Hi! New here. My chat window prints Claude's reply as it arrives. If the Claude API swaps in a backup model halfway through, do I need to hold everything back until the end? And can I tell who actually replied?*

You can keep printing text live. The feature you mean is server-side fallback, in beta, where the API retries on another model after a safety classifier refuses a request that has `fallbacks` set. While streaming such a response, your application can display text as it comes in, flag the spot where the other model takes over, and work out which model gave the answer.

With structured outputs, unfinished JSON can precede the `fallback` block after a mid-stream refusal, so parse the last `text` block.